# Decision guide: which Claude Platform tool does an agent need?

**Does the agent have to operate an application that was never built for automation?** Use computer use. Given a screenshot, the agent clicks, types, and scrolls the way a person at the keyboard would. For web applications, computer use includes the browser use tool, which also reads page structure.

**Does it need your team's methods?** Use the Skills API. A skill is a folder of instructions, scripts, and templates. You upload and version your own skills, then attach them to any request. Nothing needs hosting on your side, because skills run in Claude's code execution sandbox. Anthropic says general availability made the API for uploading and versioning simpler.

**Will it read or produce documents?** Use the Files API, the storage for what an agent reads and writes. Upload a PDF or spreadsheet a single time, refer to it by ID afterward instead of re-sending it, and download whatever files the agent creates.

**Does the job span all of these?** Combine them. Anthropic's illustrative claims agent pulls an intake document from the Files API, applies a skill holding the team's filing procedure, submits through an insurer's web portal with the browser use tool, and stores the confirmation as a file. Code execution and web search, which were already generally available, fit the same loop.

**Which platform are you on?** As of the general availability announcement:
- The Claude Platform had the computer use tool, browser use tool, Skills API, and Files API.
- Microsoft Foundry also had the Skills API and Files API.
- Google Cloud's Vertex AI was to receive the updated computer use and browser use tools, which Anthropic said were coming soon.